Suppose a team on Claude Platform wants one portion of its requests to have Sealed Safety Data (encrypted prompts, responses, and model reasoning) written to its own bucket, while other requests continue as before. The way to divide the two is with separate workspaces. The bucket arrangement belongs to Enterprise Frontier Safeguards (EFS), a beta offering for eligible organizations, and EFS takes in all requests to all models within a workspace, so one workspace can't be half in and half out.